**I put my tools on `auto` in Claude Managed Agents. One `bash` call went straight through and a later one stopped for approval. Isn't the verdict fixed per tool?**

It is decided per call. Under the `auto` permission policy, the server evaluates each tool call separately, considering the call's input and the session's content up to that point. Two calls to the same tool can therefore be treated differently, which is what you saw with `bash`.

Every call ends in exactly one of three outcomes: it runs, it is denied, or it pauses for your approval. If you want every `bash` call held for review, give that tool the `always_ask` policy, which pauses until you send a `user.tool_confirmation` event.